Helping a colleague set up a new connector in claude.ai, an IT generalist notices that the form asks only for a URL and an authentication type. He wonders how claude.ai will know where to send the login request.

For QuickDesign, the answer is discovery. QuickDesign's MCP server, at `https://app.quickdesign.io/api/mcp`, authenticates users through an OAuth 2.1 flow that walks them through QuickDesign login and consent. QuickDesign also serves this endpoint:

```
/.well-known/oauth-authorization-server
```

The claude.ai custom connector auto-discovers QuickDesign's authentication from that endpoint. That is why the quickdesign skill's MCP reference tells users to leave the authentication setting on OAuth, the default, after pasting the server URL, and then click Add. Clicking Add then opens the consent popup where the colleague logs in to QuickDesign.